**If the verification happens in a separate session, is it still "double work"?**

*My homework-help agent on Claude Managed Agents solves one problem per request. I'd open a second session that only judges the first one's solution. Students really need correct answers.*

Yes, it counts. For a one-question-at-a-time agent in Claude Managed Agents (beta), a client-side second pass is discouraged in every form: a re-check loop, another session or another model call that checks the answer, votes on it or asks for a new one. High accuracy stakes don't change this, since each extra pass multiplies the cost of every answer. Checks in your own code that call no model are fine. If a checker is explicitly required, build it and spell out the added cost per answer.